A moderator at a hobby forum clicks "abort" on a digest-writing agent that had already stalled on its spending limit. The request succeeds, yet the developer finds no trace of it in the session's event history and assumes it did nothing.

In Claude Managed Agents (beta), when every thread is paused at the budget cap, a `user.interrupt` is accepted but omitted from the event list. It stops no thread, because none is running.

It can still have an effect. If the session has open workflow runs, the interrupt can pause them, as it could at any other moment. Runs paused this way do not resume when the budget is changed or removed. To get them moving, the developer first changes or removes the budget and then sends a `user.message` asking the agent to continue its runs.